Attaching an MCP connector server after a conversation has begun takes one more beta than defining an ordinary tool in a message. With it, the `tool_addition` block in the appended system message can hold an `mcp_toolset` as its `definition`, and `mcp_servers` continues to hold the details for connecting. It works on the Claude API and on Claude Models on Google Cloud (Anthropic managed), alongside `inline-tools-2026-09-15`. The extra header is `mcp-client-2026-09-15`, which takes the place of `mcp-client-2025-11-20` because it includes that earlier beta.